**Links that arrive inside added content**

A link can reach a Cowork task without your typing or pasting it. It may sit only in a quote, a comment, or page data attached to a message you send on your computer, or only in a connected document whose text is part of that message. Claude asks before fetching such links, through the web fetch prompt, unless Skip all approvals mode is on. Some accounts lack this prompt. Older Claude Desktop versions and cloud tasks may differ, and organizations with their own model provider use other rules.